`Model not found` and `Deployment not found` are errors from Claude in Microsoft Foundry that call for three checks. Confirm that the model has been deployed. Confirm that `model` (written `Model` in the C# and Go SDKs) holds your deployment name, which by default equals the model ID, such as `claude-opus-5-6`. Finally, confirm that the model or deployment is available in your Azure region.